**A conversation about a one-point pass in a Claude cost search**

Two engineers are running an eval to find a cheaper Claude model tier and effort setting. A candidate has just beaten the floor, their pre-registered minimum score, by one point.

**Noor:** It passed. Can I make it the incumbent, so that we prune everything priced above it?

**Teo:** Compare the margin with the noise bar, the amount our eval moves between repeat runs. If the margin is inside it, the model × effort walk's promotion rule requires a second run first.

**Noor:** Does one point really disappear that easily?

**Teo:** It did in a measured frontier-hard migration. The entry tier, where the walk starts, cleared the floor at medium effort by exactly one point. That configuration scored 11 of 20 when it was selected. Unchanged, it later drew a 6.

**Noor:** Where did the 6 come from?

**Teo:** From the confirm, the pre-registered closing test. Three fresh runs gave 11, 6 and 11 out of 20. The confirm had a stability clause, and that spread failed it.

**Noor:** So the search found nothing?

**Teo:** It found a firm cost cut, with mean quality comparable to the baseline within noise. It also found a configuration noisier than the baseline, and the honest verdict stated that.

**Noor:** I would have been tempted to lead with the selection score.

**Teo:** The headline has to be the confirm's number. For savings and for quality, we publish means over the confirm's fresh runs. The selection round and the best end of a spread stay out of the headline.